**Q: I'm new to this and tried counting the tools on the Within plugin's page in the Claude marketplace. I got 21. Is that correct, and what's there apart from the process and artifact ones?**

Your count is correct: the Within plugin lists 21 tools in total. Nine relate to processes and four relate to artifacts, which leaves eight others. Two have general names, `search` and `fetch`. Three are listing tools: `list_accessible_workspaces`, `list_sessions` and `list_users`. One is `get_capture_stats`. The last two share the phrase "agent builder" in their names: `get_agent_builder_instructions` and `get_agent_builder_resource`. All of them belong to the Within MCP (Model Context Protocol) connection, which links an AI assistant such as Claude to your Within workspace.